A reviewer looking for thinking blocks, tool definitions or MCP server configuration won't find them in the record of a Claude session that ran on a user's machine. Thinking blocks are left out every time, and the definitions and configuration fall outside the transcript, although tool calls themselves do appear. These omissions apply to `GET /v1/compliance/apps/sessions/local/{session_id}/messages`, the Compliance API local session messages endpoint for Claude Enterprise organizations.